Claude Tag brings Claude into Slack. It is one of the integrations that an administrator can consider when deploying Claude Enterprise, next to connectors such as Google Drive, GitHub and Microsoft 365 and to integrations such as Claude in Chrome or Claude in Excel. Of these options, Claude Tag is the one associated with having Claude in Slack.